To display how long a background shell command ran, a Python Agent SDK application looks at the notification that arrives when the command ends. On Claude Code v2.1.334 or later, that `TaskNotificationMessage` carries the milliseconds in its `data` dict under `duration_ms`. The value is not always there: a command that the CLI couldn't time, such as one that never managed to start, gets no key, so handle a missing value.

```python
if isinstance(message, TaskNotificationMessage):
    ms = message.data.get("duration_ms")
    if ms is not None:
        print(f"Ran for {ms} ms")
```